# Timeline: one afternoon with a spreadsheet assistant

This assistant runs through the Claude API on a model that has preserved thinking and accepts system messages. Preserved thinking stays valid while the content before it is unchanged, so the application only appends.

**13:00.** The code builds `system` and the first message. Both are resent unchanged on every later request.

**13:20.** An administrator enables editing just after Claude replies. Claude's turn is last, so the code holds the instruction until the user writes again. It then adds the instruction after that newest user message:

```json
{ "role": "system", "content": "Review mode is off. You can edit cells." }
```

Claude treats this as an operator instruction. The same position applies when the newest user message holds tool results. A misplaced system message gets a 400 error.

**13:45.** Nothing has changed, so no new system message is sent. The 13:20 message remains word for word, since deleting or rewording it makes the later thinking invalid.

**14:10.** The user opens another sheet. The new value goes once into a separate text block of the outgoing user message, after any tool results, and stays there:

```json
{
  "role": "user",
  "content": [
    { "type": "text", "text": "Environment update: the active sheet is now Q3." },
    { "type": "text", "text": "Which column holds revenue?" }
  ]
}
```

**14:30.** The user asks for a total as a bare number, and the application has an instruction to attach. For Claude Sonnet 5.6, this case has its own guidance: the instruction goes in the user message, ahead of the question. Otherwise Sonnet 5.6 might miscalculate.